Leila, an operations engineer at a game studio, asks the Claude API for the allowed choices of a project label that colleagues fill in with free text. Instead of choices she gets a 400 response.

Her request was the beta List Project Tag Values call:

```
GET /v1/organizations/apps/project_tag_keys/{project_tag_key_id}/values
```

The error code is `tag_key_not_list`. It means the tag key, which is the API's term for the label, accepts any value. For such a key the API neither lists values nor adds them, so a `POST` to the same path is ruled out as well.

If the studio wants a fixed set of choices, an owner can switch the key to a list in claude.ai's settings. Leila's code can detect the case through the `details` object `BetaTagKeyNotListErrorDetails`, which carries `error_code: "tag_key_not_list"`.